**Q: Three of us asked our own AI the same thing this week and came back with different answers. Is this a known problem?**

It is. Claude Academy's course "Building effective human-agent teams" treats duplication as a pitfall of single-player AI, meaning each person uses AI on their own. When several teammates each put the same question to their own AI, repeat answers pile up, and those answers can differ, as yours did. The alternative is multiplayer AI, where humans and agents work in a shared space with shared context. There, one shared AI agent could answer the question once, in a place where everyone on the team can see it.